**How to create a first design in Claude 3D Builds**

Claude 3D Builds is a type of artifact for designing physical objects. You describe the thing you want to make, and Claude produces a 3D model that you can change, test, and export for 3D printing.

**1. Check your plan and device.** The feature is in beta on Pro, Max, and Ultra plans. The web and Claude Desktop give the best experience, and Claude for iOS and Android also support it. On iPhone, iPad, and Safari, you need iOS or Safari 26.2 or later.

**2. Turn on the required setting.** Go to Settings > Capabilities and enable Cloud code execution and file creation. In the updated Settings layout, the same setting is named Create and edit files. Claude needs it to make a design.

**3. Start the design.** There are two routes:

- In a chat, ask Claude to use 3D Builds and describe the object: "Use 3D Builds to design a headphone hook that clips onto a 25 mm desk. I'll print it in PLA."
- On the web or in Claude Desktop, hover over Your library or Artifacts in the sidebar, click "+," and choose "3D Builds." If you don't see it, look under "More." Then describe the object.

**4. Give the useful details.** Say what the object is for, list any sizes it has to fit, and explain how you plan to make it. A photo or sketch can be attached. Claude may come back with a few questions, for example about which printer or tools you own.

**5. Allow time.** A first design usually needs several minutes, and a complex one needs longer.